# Worked Example: Starting a New Claude API Project with No Beta Headers

A developer begins a reporting service from scratch in late August 2026. It will upload spreadsheets, apply an Agent Skill, and let Claude Opus 5 operate a desktop application. Older sample code that the developer finds sends beta headers, which are request headers that switch on features still in beta. The changes of August 19, 2026 on the Claude API settle which ones are needed.

**Step 1: Upload.** The Files API had left beta, so calls to `/v1/files` go out without `files-api-2025-04-14`. Omitting it selected the current response format. The upload sets `expires_in_seconds`, and the returned file object reports `expires_at`. Copying the header from the old sample would still have worked, but the previous format would have come back.

**Step 2: List.** Under the current format, the service pages through files with `page` and `next_page`, or narrows the list with the `ids[]` filter.

**Step 3: Call the Messages API.** A request that references the uploaded file needed no Files header either. The Skill loads through the `container` parameter, and `skills-2025-10-02` was no longer required for that or for the Skills API at `/v1/skills`. A request that still sent the Skills header worked unchanged.

**Step 4: Add computer use.** The developer picks `computer_toolset_20260801`, the version that left beta and took no beta header. Three properties shape the handler. Batch actions allowed several actions in one turn, so the code must be ready for more than one. `zoom` was enabled by default. Settings applied per member through `configs`.

**Result.** All three features run on the Claude API with no beta header.